A developer who wants Claude API activity to show up within a PHP application's existing OpenTelemetry trace should make the Anthropic PHP SDK call while one of the application's own spans is in progress. Placing the call there connects the API spans to that trace. The result is a containment chain: the API span lies within the SDK span, and the SDK span lies within your span.